A QA engineer, Ruslan, is curious what comes back when a coding assistant is asked only for tests of a sign-in system. He wants to know the language, the framework and how the tests are arranged.

Anthropic's guide "Scaling agentic coding across your organization" shows one such result in its test-driven development example. Asked to create comprehensive tests for a user authentication system, Claude Code responds with a Python pytest file, `tests/test_auth_system.py`. The tests live in one class and are grouped under comments. In outline:

```python
# tests/test_auth_system.py
class TestUserAuthentication:
    # Registration Tests
    # Login Tests
    # JWT Token Tests
    # Password Reset Tests
```

The four groups match the four features that the request listed: registration, login, password reset and JWT token management. Test names inside them include `test_register_user_success`, `test_login_success`, `test_generate_access_token` and `test_request_password_reset`, which give Ruslan one example from each group.